A qualifying seat in Claude Tag is what a person needs before Claude will work with them in a one-to-one Slack direct message (DM). These DMs run on the user's own claude.ai account, so that user's seat is what counts. Two kinds qualify: a seat that includes Claude Code, or, on the Enterprise plan only, Cowork access on a **Standard** seat or a usage-based **Chat** seat. The requirement doesn't extend to channels, where mentioning `@Claude` doesn't depend on the sender's seat.